**Q: I'm new to dealership software. When VinSolutions writes a message to a car shopper, what is it based on, and what keeps the vehicle details from being wrong?**

VinSolutions CRM, a Cox Automotive product for dealer-consumer communications, uses Claude to generate personalized emails and texts based on real consumer shopping interests. For accuracy, the system verifies vehicle information against Cox Automotive's proprietary database. There is a second check as well: Cox Automotive's systems present the AI-generated content to the user for validation and acceptance. Anthropic's case study says the approach drives more engaging interactions between dealers and consumers that lead to appointments and sales.